Showing or hiding members' personal usage breakdowns in Claude isn't reserved for the Primary Owner alone. In an Enterprise organization on usage-based billing, an Owner can do it as well, and so can someone in a custom role whose Billing permission is set to "Can manage". Any of these people makes the change, which is organization-wide, by flipping the Member analytics toggle on or off.